**Choosing a follow-up once Claude Cowork has built a revenue comparison**

Suppose Claude Cowork has already charted your 2025 revenue growth, taken from board decks, against GDP growth and inflation from FRED, a website of economic data. You can keep going in the same conversation. The right follow-up depends on what the chart still lacks.

**If the economic picture is too narrow,** ask for more indicators. Claude pulls the additional series from FRED and updates the existing chart with all of them in one pass:

> "Add unemployment rate and consumer confidence to the comparison. Update the chart to show all four indicators against our revenue growth."

**If one year is too short a view,** and you have older board decks, tell Claude where they are. It reads them too and builds a multi-year comparison:

> "I also have 2024 and 2023 board decks in the archive folder. Pull those and extend the chart to show a 3-year trend of our growth vs the economy."

**If the analysis is settled and you need something to present,** request the slide. Claude creates a formatted PowerPoint slide with the chart and key takeaways, and saves it in the folder you name:

> "Create a single PowerPoint slide with the chart, the key numbers, and three bullet points I can use as talking points. Save it to my board-prep folder."

Whichever you pick, the result arrives as a file on your computer. Charts, summaries and slide decks from Claude Cowork land directly in your working folder, with no download from the chat and no extra steps.